**Which assistant messages you can still send to Claude**

Adding assistant messages in the earlier parts of a conversation works as before in the Claude API, even on Claude 4.6 and later models and Claude Mythos Preview. Those models reject one specific case: a partial assistant message in the final turn, supplied for Claude to complete. That case is known as prefill, and earlier models continue to accept it. Gains in intelligence and instruction following mean that most applications can now get the same result without a prefill.